**`bill_to: "user_profile"` and the header it depends on**

`bill_to: "user_profile"`, set in `billing_policy`, tells the Claude API to charge a linked customer under Claude Platform linked billing (beta). The setting doesn't say which customer, so the request also carries that customer's user profile ID in a header:

```
anthropic-user-profile-id: <customer's user profile ID>
```

Without the header, the response is 400 `user_profile_required`. One exception applies: a request that authenticates with the customer's own access token may leave the header out.